With automatic caching, a Claude Messages API request turns on prompt caching through one top-level `cache_control` field. The system chooses the cache breakpoint, the point up to which the prompt is cached, by placing it on the last cacheable block, and it advances that breakpoint as the conversation lengthens. Multi-turn conversations with a growing history are the best fit. In Python:

```python
client = anthropic.Anthropic()

response = client.messages.create(
    model="claude-opus-5-6",
    max_tokens=1024,
    cache_control={"type": "ephemeral"},
    system="You are a patient chess coach.",
    messages=[{"role": "user", "content": "How should I open as white?"}],
)
```